**Q: Using `text_editor_20250728`. Which tool name do I match on, and which commands do I implement?**

Match on `str_replace_based_edit_tool`. That's the name under which tool use requests arrive with `text_editor_20250728`, the version of Claude's Text Editor Tool for Claude 4 and later models.

Your implementation needs to handle all four commands:

- `view`
- `str_replace`
- `create`
- `insert`

The command comes in the `command` field of the tool input, so your code reads that field and routes to the matching function. Claude has only the tool's schema built in, which means each of the four needs a working function on your side. These details are specific to this version: the older `text_editor_20250124` uses the name `str_replace_editor` and also has `undo_edit`.